The skill in Anthropic's single agent loop kit, a Claude Code skill kept in the kit's `skill/` directory, is meant to live somewhere else once a person applies the kit to a system of their own. Its place then is that person's agent repository, not the kit's repository (anthropics/single-agent-loop-kit). The kit's CLAUDE.md tells Claude to point such a person to the part of `README.md` headed "Use it on your own system", which covers this case.